# Questions and answers: how compaction affects the bill on Claude Haiku 5.5

Compaction at a token threshold, on the Messages API, summarizes a conversation when its prompt reaches a chosen size called the trigger. The figures here come from Anthropic's 45-request test sessions on Claude Haiku 5.5, which used the 5-minute cache and added 10,000 tokens per user turn.

**How is a compaction priced?**
It involves a summary and a reply, each with its own prompt. On Claude Haiku 5.5, the size of the summary's prompt sets the summary's rate, and the size of the reply's prompt sets the reply's rate. Long context prices apply above 100,000 prompt tokens.

**Does the default trigger avoid long context prices?**
No. At 150,000 tokens, the prompts for all 3 summaries in a session were over 100,000 tokens, as were the prompts for 15 of the 45 replies.

**How much cheaper was a 90,000-token trigger per request?**
Counting from the request after the first compaction through the last compaction, the default averaged $0.00605 USD and the 90,000 trigger averaged $0.00181 USD, about 70% less.

**Is that because shorter conversations contain fewer tokens?**
Only in small part. If every prompt had been billed at the rates for prompts up to 100,000 tokens, the default trigger would have cost $0.00206 USD per request, and 90,000 would have saved 12%. The rest of the gap comes from staying out of the long context prices.

**Was effort lowered to reach these numbers?**
No. The sessions ran with adaptive thinking at the model's default effort level, which on Claude Haiku 5.5 is `medium`.

**How consistent were the results?**
Each setting ran three sessions on the Claude API, and costs within a setting agreed to within 4%.